**From one day to five years: MCP tunnel credentials in Claude Enterprise, ordered by lifetime**

An MCP tunnel in Claude Enterprise depends on credentials whose lifetimes differ widely. Sorting them from shortest to longest shows how often each needs attention. The certificate figures below hold when the setup component of the tunnel stack (the software that you deploy for the tunnel) creates the certificates. If you supply your own certificates, the upkeep is different.

**1 or 7 days: the setup token.** With it, the setup component can add, view, and revoke the tunnel's certificate authorities (CAs). An Owner revokes it when setup is finished, and the install keeps running without it. A deployment with its own certificates never needs one.

**90 days: the server certificate.** This certificate tells Anthropic which proxy it is talking to. The Helm chart puts renewal on a schedule. On Docker Compose, scheduling the renewal is your job.

**90, 180, or 365 days: the connect token.** A tunnel client presents it to connect to the tunnel and to receive the tunnel's requests. To keep service going, an Owner creates a fresh token and you swap it in for the old one.

**5 years: the CA.** The CA signs the server certificate. Replacing it takes a new setup token from an Owner, so the longest-lived credential is renewed with the help of the shortest-lived one. A tunnel has room for 2 CA certificates that aren't revoked, and an expired CA still occupies one of those places.

Three of the four stop traffic when they run out: requests fail once the connect token, the server certificate, or the CA expires. The setup token is the exception, because a running install doesn't use it.